"Code execution and file creation" is an option in an organization's Claude settings that affects how Claude for M365 handles attachments under a Claude account sign-in. When it is turned off, the add-in does not upload attached files, and Claude does not run code on Anthropic's servers. The same applies when the add-in can't read those settings. File content still leaves the device: the add-in reads the files locally and sends what Claude reads from them, along with attached images, to the model endpoint that the deployment is configured for.